**What structured outputs take over from a prefill**

Structured outputs make a Claude Messages API response follow a schema that you supply. That makes them the substitute for a prefill (a developer-written `assistant` message placed last in `messages`) whenever the goal is JSON of a known shape. The request ends with a `user` message instead. An `enum` in the schema goes further and confines a value to fixed options, with one exception: capitalization on Claude 5.5 and earlier models.